**The `display` field of adaptive thinking**

`display` is a field inside the Claude API's `thinking` request parameter. The Claude Cookbook's latency optimization notebook sets it to `"omitted"`, but only when the thinking type is `"adaptive"`. Requests with the type `"disabled"` (used for Claude Haiku 5.5) or `"between_tools"` (used for Claude Sonnet 5.5) are sent without it. The notebook's Python code first builds the object with the type alone and then adds the field conditionally:

```python
thinking = {"type": self.thinking}
if self.thinking == "adaptive":
    thinking["display"] = "omitted"
```